Late in a sprint, a backend programmer building a meeting recorder for a sales team finds that her request for a Zoom access token fails. Sometimes the response is a page of HTML, and after she edits the configuration it becomes a 404. She is about to start rechecking her credentials.

The partner-built Zoom plugin in Anthropic's knowledge-work-plugins GitHub repository suggests looking at the address. Its OAuth troubleshooting page lists using the wrong endpoint as a high-frequency mistake, and it treats token calls that return HTML or a 404 as a sign to check which endpoint is being called. The page's wording is: "If token calls return HTML or 404, check that you are not calling `/oauth/token`."

The token exchange URL that the page gives is the full address:

```
https://zoom.us/oauth/token
```

She compares the URL her code actually requests against that one.